**Stopping a job while Claude sits in `wait`**

Claude's last response is a call to `wait` that the application hasn't answered, and now the user cancels the async job. One `user` message handles both matters: it answers the held wait call with `A result arrived.` and carries the result that ends the job's call. Any other unanswered `tool_use` block in that response gets its result there too. Had Claude not responded since the call's last result, the application would overwrite that result instead of adding another, preserving a progress update's output. The ending block in both cases is a `failed` result, the Claude API's way to close a call early.